**Default model of the built-in Auto mode safety check**

Claude Code's built-in safety check reviews Auto mode sessions in Claude Desktop on 3P when the model provider doesn't. By default it runs on Claude Sonnet 5, though some sessions use a different model. Its requests carry Claude Code's ID for Sonnet 5, such as `claude-sonnet-5` on a gateway, or `us.anthropic.claude-sonnet-5` with your region's prefix on Amazon Bedrock. The check can use the session's own model in two cases: `inferenceModels` is set without that exact ID, or the check's first request in a session fails.